Several colleagues will message Rafael's homemade bridge into Claude Code, and he wants each answer addressed to the conversation it came from. He is building a Claude Code channel, an MCP server that pushes events into a session, and the place to explain this to Claude is the `instructions` string passed to the `Server` constructor in TypeScript. For a server named `webhook`, it reads:

```ts
instructions:
  'Messages arrive as <channel source="webhook" chat_id="...">. ' +
  'Reply with the reply tool, passing the chat_id from the tag.',
```

The first sentence describes the tag that wraps an incoming message. The second tells Claude to respond through the `reply` tool, which the server exposes for outbound messages, and to pass along the `chat_id` found on that tag. Channels are still a research preview, and a Team or Enterprise organization must turn them on explicitly.